What data do employees share with Claude? Running a data classification engine over Claude chats, files, and projects shows an enterprise security team the answer, and Cyberhaven does that with its own engine through the Claude Compliance API. Those three content types are part of the conversation content the API exposes for Claude Enterprise, while Claude Platform customers get activity feed events without conversation content. A Cyberhaven setup guide explains the connection.